Before an alert is created or a vendor record is updated in Bitsight from a Claude conversation, the user sees exactly which action is proposed and with which parameters. Nothing is executed until the user gives explicit confirmation. This approval step applies to write operations made through the Bitsight MCP server, which connects Claude to an organization's Bitsight data and the Bitsight API.